`roles/claude.admin`, `roles/claude.user` and `roles/claude.viewer` are the Google Cloud IAM roles that belong to Claude Models on Google Cloud (Anthropic managed), the Claude API that Anthropic operates and customers reach through a Google Cloud project. Access control on that platform runs through IAM, and these three are its roles. Claude on Vertex AI, which Google operates, relies instead on Google's own roles for Vertex AI.